Tenants of an apartment building report leaks and broken locks through a chat assistant. The developer has the address and token for a hosted work-order service and is about to write "which actions are allowed" into the same object as the URL.

Claude's MCP connector, a beta feature of the Messages API for remote Model Context Protocol (MCP) servers, keeps those concerns apart. The `mcp_servers` array carries the URL and authentication. Tool selection and tool settings belong to an MCPToolset, an entry in `tools` with `"type": "mcp_toolset"`. Its required string `mcp_server_name` links it to the server's `name`. With the Python SDK and Claude Opus 5.6:

```python
response = client.beta.messages.create(
    model="claude-opus-5-6",
    max_tokens=1000,
    messages=[{"role": "user", "content": "My sink is leaking."}],
    mcp_servers=[{
        "type": "url",
        "url": "https://example-server.modelcontextprotocol.io/sse",
        "name": "work-orders",
        "authorization_token": "YOUR_TOKEN",
    }],
    tools=[{"type": "mcp_toolset", "mcp_server_name": "work-orders"}],
    betas=["mcp-client-2025-11-20"],
)
```